Anthropic evaluated the citations feature of the Claude API against purely prompt-based approaches, in which a prompt simply asks Claude to cite its sources. In those evaluations, the feature is significantly more likely to cite the most relevant quotes from documents. This quality gain is one of three advantages of citations over prompting. The other two are possible cost savings and guaranteed valid pointers to the provided documents.